By about 72 hours after a request, an undelivered write to your own bucket is finished: the retries stop and Anthropic deletes the data. Nobody can bring it back, and it never moves to Anthropic-managed storage as a substitute destination. Don't read the 72 hours as your repair deadline, because data can be lost if the bucket isn't restored within about 46 hours of the request. This is how failed writes end for customer-owned storage in the Enterprise Frontier Safeguards (EFS) beta.